According to the `bar-prep-questions` skill in Anthropic's claude-for-legal repository (Law Student plugin), NextGen jurisdictions form their own category of bar exam structure, rolling out starting July 2026. The NextGen Bar Exam, developed by the NCBE, uses an integrated foundational concepts format. The skill says this format drops four areas as standalone tested subjects: Trusts & Estates, Family Law, Conflict of Laws and Secured Transactions.